Reviewing an incident thread, a quality engineer at a payroll software company saw a config change marked "probable" and a network issue marked "ruled out." She wanted to know whether those labels were casual or fixed, and whether they could describe the severity level too.

They come from the finding format of the `incident-investigate` skill in Anthropic's claude-tag-oncall plugin. That format expresses certainty with five terms: confirmed, probable, possible, unlikely and ruled out. The words apply only to the cause of an incident. Severity is handled separately: Claude is told to state it as a guess in the organization's own terms, with the one fact that would move it up or down, and with no confidence scale or percentage. A cause can be "probable," but a severity level carries none of these five labels.